**Why a browser use request can fail before Claude runs**

A Messages API request that includes the browser use tool can be turned away without Claude running at all. Validation covers the whole conversation, so the cause may be the toolset entry itself or any member tool's `tool_use` or `tool_result` block, including one from an earlier turn. An unsupported model is another cause: the requested `model` must support `browser_toolset_20260801`, as `claude-opus-5-5` and `claude-sonnet-5` do. In all of these cases the Claude API responds with an `invalid_request_error`.